A QA specialist understands how to describe a user who asks directly for a Claude Code agent's help. She finds it harder to picture the cases where no one asks, and she wants concrete samples.

"Agent Triggering: Best Practices", from the agent-development skill of Anthropic's plugin-dev plugin, gives one sample for each of the three non-explicit trigger types. For proactive triggering, the assistant has just authored database access code and should check for SQL injection and other database-layer risks before declaring the task done. For an implicit request, the user describes existing code as confusing or hard to follow, which is treated as a request to refactor for readability. For a tool-usage pattern, the assistant has just made multiple edits to test files, so the agent verifies that the edited tests still meet quality and coverage standards before continuing.